Whether a supplier-related defect has been seen before is recorded as one of four options in Anthropic's claude-for-manufacturing plugin. A first sighting is `first_occurrence`. A repeat is either `recurrence_prior_capa_held` or `recurrence_prior_capa_failed`, depending on how the earlier corrective and preventive action (CAPA) fared. The remaining option is `no_searchable_history`. The enum holding these values carries the "Degrades" label in the supplier-caused flag contract and is named `recurrence`.